**Q: I've been using Claude on the web for a while and it's been fine. What would the desktop app actually add, and which systems does it run on?**

The Claude desktop app adds access to something Claude on web and mobile can't reach: the folders and applications on your own computer. According to Anthropic's Claude product overview page, the app is available for macOS, Windows and Windows (arm 64). Anthropic's advice depends on where your work is kept. If it lives in local folders and in applications on your machine, the page suggests starting with the desktop app. The app isn't required, though, since Claude also runs on the web and on iOS and Android.